**Do MCP Working Groups put every decision to a vote?**

Voting is the second step, not the default. Under SEP-2149, the Final Model Context Protocol process proposal created 2025-01-15, Working Groups reach binding decisions through a three-step progression, and each step is attempted before moving to the next. The default is lazy consensus, where an announced proposal is accepted if nobody blocks it by the deadline. When lazy consensus is blocked, the group holds a formal vote. If that vote fails to resolve the matter because it has no quorum, does not pass, or its result is contested, the Lead escalates to the Core Maintainers.